**Rewriting a prompt during a move from Claude Sonnet 5.5 or Claude Haiku 5.5**

Say a team leaving Claude Haiku 5.5 or Claude Sonnet 5.5 for Claude Sonnet 5.6 needs to reword its system prompt or adjust a tool as part of the move. New conversations are the place for that edit. A related requirement holds for all Messages API code on Claude Sonnet 5.6: if requests pass the model's thinking blocks back, the tools, the system prompt, and the prior turns have to remain as they were.